"How do I hand Claude my Pydantic class?" asks the developer of a coworking-space booking tool, who until now has pasted the field names into the prompt and sliced the JSON out of the reply by hand.

In the Python SDK, a structured outputs request, one whose response follows a schema sent along with it, goes through `client.messages.parse()`. The class itself is the value of `output_format`, next to `model`, `max_tokens` and `messages`, and the result is on `response.parsed_output`:

```python
from pydantic import BaseModel

client = Anthropic()


class Classification(BaseModel):
    category: str
    confidence: float
    tags: list[str]
    sentiment: str


feedback_text = "Quiet desks, but the booking page froze twice."
response = client.messages.parse(
    model="claude-opus-5-6",
    max_tokens=1024,
    output_format=Classification,
    messages=[{"role": "user", "content": f"Classify this feedback: {feedback_text}"}],
)

print(response.parsed_output)
```

Note that `output_format=Classification` names the class, with no parentheses after it. The hand-written slicing code can go.